Hannah is laying out a table for an operations dashboard at a publishing house and needs to pick columns for each skill: a readable name, who made it, and when it last changed.

The example 200 response of the Claude API's beta List Skills endpoint (`GET /v1/skills`) shows what an entry in `data` contains:

```json
{
  "id": "skill_01JAbcdefghijklmnopqrstuvw",
  "created_at": "2024-10-30T23:58:27.427722Z",
  "display_name": "display_name",
  "latest_version_id": "latest_version_id",
  "source": {
    "type": "custom"
  },
  "type": "skill",
  "updated_at": "2024-10-30T23:58:27.427722Z"
}
```

She maps `display_name` to the name column, `updated_at` and `created_at` to the date columns, and keeps `id` and `latest_version_id` as identifiers. One detail matters for her code: `source` is an object, so the origin column reads `source.type` and not `source` itself. The `type` field in the example is `"skill"`.